The Claude directory submission portal, through which developers on paid Claude plans submit plugins, puts each submission through two checks: validation and a safety scan. According to Anthropic, these checks happen as soon as the developer sends the submission. They apply to each submission, whether it points at a remote MCP server or is a GitHub repo that bundles MCP servers and skills.